**Pairing session: planning a reader for the Access Transparency log**

Two engineers at an organization with Access Transparency enabled discuss its transparency log, the beta, append-only record of Access Transparency events.

**Priya:** Do we request a new permission for the log?

**Tomás:** None exists. Our Activity Feed key works, because the log uses the same Compliance Access Key and the same `read:compliance_activities` scope. Whatever key reads our feed, ours or our parent organization's, reads the entire log.

**Priya:** Only hashes, presumably.

**Tomás:** More than hashes. `GET /tile/{level}/{index}` gives a Merkle hash tile, but `GET /tile/entries/{index}` gives an entry bundle, the leaf bytes themselves, and those contain event fields. `GET /checkpoint` serves the newest signed checkpoint and `GET /keys` the verifier key set. They are four of six read-only endpoints under `/v1/compliance/transparency_log/`.

**Priya:** Is the format proprietary?

**Tomás:** Checkpoints, tiles and entry bundles match the C2SP tlog-tiles wire format exactly.

**Priya:** The feed retains activities for 6 years. Do the bundles age out on that schedule?

**Tomás:** No. The log has no expiry, and an event's leaf fields remain as long as the log remains, which includes after our organization is deleted. Anthropic doesn't remove entries, and we can't delete or edit them.

**Priya:** So the key is all we need to begin verifying.

**Tomás:** It's one of three prerequisites. The second is our organization UUID, copied from the Claude Console, because it must not come from the API we are checking. The third is durable storage for the last checkpoint we verified. A checkpoint is the signed statement committing to every entry so far, and later runs compare against the one we saved.